**Planning review: does the Claude batch retry pattern cover our deployments?**

An engineering group runs Claude Message Batches for three products on different clouds. It wants one approach to refusals, the requests that a safety classifier declines: collect them and resend them to another model. Three questions were settled before the work began.

*Are our platforms listed?* One product uses Microsoft Foundry, one uses Claude Platform on AWS and one calls the Claude API. Anthropic marks the pattern stable on all three. It is also stable on Amazon Bedrock, on Amazon Bedrock (bedrock-runtime), and on Claude Models on Google Cloud, whether Anthropic managed or Google managed.

*Are our models listed?* The products run `claude-fable-5-1`, `claude-fable-5-2` and `claude-mythos-5-2`, and each is listed as supported. The supported Fable and Mythos models also include `claude-fable-5`, `claude-mythos-5` and `claude-mythos-5-1`.

*What must the shared code do?* Two requirements came out of the review:

1. Detection has to look at the stop reason. A declined request is returned with the result type `succeeded`, and only the stop reason `refusal` distinguishes it from an answered one.
2. The retried request can't be copied over unexamined. One product sends multi-turn conversations that contain thinking blocks, and those blocks may remain in the history. The request's settings, however, have to fit the second model, so each product's settings get checked against its retry model before anything is resent.